"By what standard does it decide that a comment is worth making?" Fatima, who evaluates tools for a design agency, put that question on her checklist for Claude Tag, the Anthropic product that adds Claude to Slack channels.

Anthropic described its method on August 13, 2026. To make Claude speak up only when it is useful, Anthropic grades Claude's channel-by-channel choices against a rubric, that is, a set of criteria for scoring. The rubric is based on principles like these:

- how useful the comment is,
- how confident Claude is in the response,
- whether there is a person better suited to respond.

Anthropic offers these as examples of the principles involved. The third one bears on Fatima's agency, where a question often belongs to a particular designer: whether a person should answer instead is part of what gets graded.